**Knowing that the model is reasoning, without the content**

A live progress feed built on Claude Managed Agents can tell a user that the model has begun reasoning, but the event behind that signal does not reveal the reasoning itself. The Chat SDK × Claude Managed Agents quickstart (anthropics/claude-quickstarts) describes this event as start-only and includes it among those it reports to the browser's activity feed during a turn. The event's name is `agent.thinking`.